**Minimal Python example of a Claude API request with a tool?**

Build a `messages` list with the user's question, then pass it to `client.messages.create()` together with the tool's schema:

```python
messages = []
messages.append({
    "role": "user",
    "content": "What is the exact time, formatted as HH:MM:SS?"
})

response = client.messages.create(
    model=model,
    max_tokens=1000,
    messages=messages,
    tools=[get_current_datetime_schema],
)
```

Here `client` is your API client, `model` holds the name of the Claude model you are calling, and `get_current_datetime_schema` is the JSON schema that describes the `get_current_datetime` function. The line that makes this request tool-enabled is `tools=[get_current_datetime_schema]`. Because `tools` expects a list of JSON schemas, even a single tool goes inside square brackets.